**How many types of Developer API key does Claude have, and where do I set the type?**

There are three, and the type follows from **Linked account** in the Claude Console's **Create key** dialog. That setting determines who the key acts as when your code calls Claude.

* **Personal key:** select your own name, which is marked **(you)**.
* **Service account key:** select a service account. Only organization admins can pick one.
* **Legacy workspace key:** select **Not linked**. Don't use this type for new integrations.

For new work, that leaves the personal key and the service account key, and the second needs an organization admin to make the selection.